**Last time I swapped our compliance key I deleted the old one first and the nightly sync failed. What should I have done?**

Deletion should have come last, because removing a Compliance API key takes effect on the next request. To avoid an outage:

1. Create a new key with the same scopes as the current one.
2. Update the integration to use the new key.
3. Verify that the integration succeeds with it.
4. Delete the old key.

A replacement Console Admin API key may not match its predecessor exactly: it also gets the Safety Cases scopes if you create it while the Safety Cases API is available. A key that reads other organizations too is replaced through the Centralized Management key process.